A support agent at a camping-gear brand has taught himself enough code to build a return-reason tagger with Claude. He has the organization user role on Claude Platform and can't work out how to get a credential.

With that role, he needs a workspace where he is a Workspace Developer, Workspace Limited Developer, or Workspace Admin. To create a Developer API key in the Claude Console:

1. Open the API keys page and click **Create key**.
2. If the dialog first offers other ways to connect, click **Somewhere else**.
3. Set **Scope** to that workspace.

If **Create key** is missing or disabled, or the Console says he doesn't have permission, he asks an organization admin. The admin can change his role, change the key creation settings, or create a service account key for the tagger.